Salesforce in Claude is an offering featured in the Claude Marketplace, the site at claude.com/marketplace where teams add plugins, buy agents and products, and find service partners. It brings Salesforce data and intelligence into conversations with Claude. The marketplace describes it in one sentence: "Bring Salesforce data and intelligence into every conversation."